Sponsored content, lead generation forms and audience targeting are the LinkedIn Ads tasks named in the listing of one cross-platform advertising plugin in the Claude marketplace. A user working on LinkedIn campaigns reaches the tools for these tasks conversationally, by asking in natural language. The plugin that supplies them is Adspirer, also called Adspirer Ads Agent.